# Worked example: provenance across one shopping connection

This example follows a hosted shopping agent through one connection to storefront-mcp-server, the reference MCP server in the `anthropics/commerce-agents` repository. The server executes tools with `shopping_agent.executor` and keeps one executor per connection, so the connection has a single provenance record. Certain reads add to that record, and the cart writes are gated on it.

**A new product.** The customer asks for a kettle. The agent calls `search_products`, then `get_product_details`; both reads record provenance. It then calls `add_to_cart`, which is provenance-gated and also capped.

**A repeat purchase.** Next the customer wants something bought before. The agent calls `get_orders`, and the order items that come back count as provenance, which is what `add_to_cart` is gated on.

**An item already in the cart.** Suppose the cart holds a mug that no read on this connection has recorded. `update_cart_item` accepts provenance or cart membership, so membership satisfies its gate, though it remains capped. `remove_from_cart` accepts the same two alternatives.

**Whose cart it is.** None of these calls carries a user id, because a user id is never a tool argument. The reference server acts for the one customer named by `STOREFRONT_MCP_USER_ID`. A production server, according to the README, takes the customer from the authenticated request, builds a `ShoppingSessionContext` for each connection, and keys executor, cart and memory by that identity.

The tools appear under the registry's descriptions and input schemas, so the contract the hosted agent works from matches the repository's other two paths.